Watching a poem fill a tool's `lines_of_text` array piece by piece, from the start of the parameter onward, is possible on the Claude API when input is forwarded as soon as Claude writes it. The pieces tend to run longer than under buffered streaming and have fewer mid-word breaks. The setting behind this is `eager_input_streaming: true` on the tool, which enables fine-grained tool streaming. Strict tools may not follow the pattern: bigger parts, or a single delivery, remain possible for them.